**Q: Honestly, I don't know what TRES settings exist. What happens if I just type "show me the settings" with the TRES Finance plugin?**

For a vague request like that, the plugin's tres-settings-management skill tells Claude to offer a set of categories, each with a plain-language explanation of what it controls. There are ten:

1. Cost Basis
2. Commit Pipeline
3. Internal Transfers
4. Pricing
5. ERP Integration
6. Dashboard & Features
7. Staking
8. Reconciliation
9. Reports
10. Platform Collection

Pricing, for example, is explained as where asset prices come from, stablecoin pegging and swap alignment. The TRES Finance plugin is built for Claude Code, and this skill reads and changes settings through the TRES MCP GraphQL API.